**Q: Matter slugs in the litigation-legal plugin put the year first, like a filing number, don't they?**

No, the year goes at the end. A slug is the short identifier that names a matter's folder, `matters/[slug]/`, and the `/matter-intake` skill in the litigation-legal plugin (anthropics/claude-for-legal) builds it from the matter name in lowercase, with hyphens, finishing with the year. The skill's illustrative examples are `acme-v-us-2026`, `employment-smith-2026` and `ftc-inquiry-2026`. Before writing anything, Claude is instructed to confirm that the slug is unique in `_log.yaml`, the portfolio log that holds one structured row per matter.